One nightly job writes crop advisories for every farming cooperative on an agriculture platform. The team considered hard-coding a single destination for the job, but only some cooperatives passed the eligibility check. They also worry about things the job set up earlier in its current location.

A workload that serves more than one traffic group should choose the workspace for each request from the company's eligibility results. For each cooperative, the job looks up the recorded result. Requests for end customers eligible for zero data retention (ZDR) go through the Claude workspace with ZDR, and the rest go through the workspace with 30-day retention.

The worry about earlier setup is justified. A workload that changes workspaces can't reach some resources from its old workspace, so the team should check which resources are scoped to a workspace before switching. This workspace routing applies on the Claude API, Claude Platform on AWS, and Claude Models on Google Cloud (Anthropic managed).